While reconciling figures for a public library system, a procurement officer noticed something odd in the report that her Organization Owner had shared from Claude for Government. Some seats listed activity, yet had no cost beside them. She wondered whether the report was broken.

One documented behavior can explain the gap. The report came from the Breakdown tab, the beta view announced on Dec 17, 2026 in which Organization Owners see usage and estimated spend by member, product, and model. According to Anthropic's changelog, "Anthropic-managed seats show usage but no spend." Her next step is to check whether the seats in question are Anthropic-managed. If they are, the tab is working as described: it reports how much those seats were used and gives no spend figure for them.